Preparing a Team or Enterprise organization for Claude Science (beta) in Cowork, without **Chat and Cowork unified**, starts with an Owner verifying that Cowork is on. One prerequisite has a wider effect: it permits members to run local MCP servers of their own adding, and a device policy may override it. That setting is **Allow local MCP servers**, under **Organization settings > Connectors**. The other, under **Organization settings > Capabilities**, is **Local tasks**. Each must be on only where it appears in the organization's settings.